**Request verified** is the option through which an organization asks Anthropic for Verified status for itself in Anthropic's directory of Claude plugins and connectors. To reach it, open the **Submissions** page of the developer portal at claude.ai/directory/manage, select **Help and appeals**, then select **Request verified**. The request needs a paid plan and a proven domain, and a person at Anthropic decides it. This organization status is separate from the Verified label on a connector listing.